**Code review: reviving a summarizer built on Claude Instant**

A pull request brings back an old summarization job that calls the Claude API and moves it to API version `2026-10-21`. The relevant request fields are unchanged from the original:

```json
{
  "model": "claude-instant-1.2",
  "temperature": 0.2,
  "top_k": 40
}
```

**Comment on `model`.** This ID no longer works. `claude-instant-1.2` was retired on November 6, 2024, along with `claude-instant-1.0` and `claude-instant-1.1`. A retired model is unavailable, so the call fails. Please change it to `claude-haiku-4-5-20251001`, which Anthropic lists as the recommended replacement for all three Claude Instant IDs.

**Comment on `temperature` and `top_k`.** Correcting the model is not enough for this job to run. API version `2026-10-21` removes `temperature`, `top_p` and `top_k`, and a request on that version that sends any of them gets a 400 error. Dropping only one of the two lines would leave the error in place, so both need to go.

**Comment on how to steer the output.** For these parameters, the recommendation is to omit them and rely on prompting. If the job needs summaries in a fixed shape, say so in the prompt, for example: "Summarize the ticket in three short sentences, in plain wording."

The same fields after the requested changes:

```json
{
  "model": "claude-haiku-4-5-20251001"
}
```

**Before merging.** Run the job's sample tickets through `claude-haiku-4-5-20251001` with the revised prompt and check the summaries, since both the model and the request settings have changed.